The secrets for a dental-supply marketplace already live in AWS Secrets Manager, and its developer would rather not mount a private key on disk. Its self-hosted Claude Managed Agents server signs agent tokens, the tokens that identify an agent to the services it calls, and it can read the PEM private key from either place.

For a file, `agent_identity.key_file` (env `CMA_AGENT_IDENTITY__KEY_FILE`) takes the path. For the secret manager, `agent_identity.key_secret` (env `CMA_AGENT_IDENTITY__KEY_SECRET`) takes the name of the secret, written without `secret_store.prefix`. If the prefix is `cma/` and the full name is `cma/signing-key`, the value is `signing-key`.

When switching, the developer removes `key_file` as he adds `key_secret`. The server needs exactly one of `key_file`, `key_secret`, and `kms_key`, the last being for a key management service. It also needs `agent_identity.issuer`.